"How big is this company compared with everyone else doing the same thing?" A technology reporter gets that question from her editor while drafting a piece on services that build software from a typed description. A raw user count will not answer it, because the editor wants a share of the field.

For Base44, a platform that lets people who don't write code create working apps from natural language, Anthropic's customer case study offers such a figure. It says Base44 captured more than 10% of the AI-powered app builder market within four months, from June to October 2025. The case study adds that Claude served during this growth as the "creative center" that maintains consistent quality at scale.

The reporter should print the share with its dates, June to October 2025, and attribute it to Anthropic's Base44 case study.